A Claude Platform usage or cost total limited to certain products can omit more than expected: besides traffic attributed to other products, rows carrying no product at all disappear. Running the read a second time without the restriction and comparing totals shows how much was excluded.

```
GET /v1/organizations/analytics/cost
  products[]=managed_agents_api

GET /v1/organizations/analytics/cost
```

This is how the `products[]` filter of the Usage and Cost Analytics API behaves.